**`assume_role` on Claude apps gateway Bedrock upstreams**

`assume_role` is an option for Bedrock upstreams in the Claude apps gateway, the upstreams through which the gateway sends requests to Amazon Bedrock. It was added in Claude Code 2.1.281 (September 23, 2026). With it, the gateway calls Bedrock as an IAM role that it assumes through STS. The role can live in another AWS account if needed, and the gateway can optionally use one session per developer.